**Confirming that Claude delegated work (TypeScript Claude Agent SDK)**

To find out whether Claude handed a task to a subagent instead of answering directly, inspect every message that `query()` streams and look for a tool call that starts the subagent. Such a call is a content block whose `type` is `"tool_use"` and whose `name` is `"Agent"`. Before Claude Code v2.1.63 the same block was named `"Task"`, so a check that should work across SDK versions tests for both.

```typescript
for await (const message of query({
  prompt: "Use the code-reviewer agent to review this codebase",
  options: {
    allowedTools: ["Read", "Glob", "Grep", "Agent"],
    agents: {
      "code-reviewer": {
        description: "Expert code reviewer.",
        prompt: "Analyze code quality and suggest improvements.",
        tools: ["Read", "Glob", "Grep"]
      }
    }
  }
})) {
  const msg = message as any;
  for (const block of msg.message?.content ?? []) {
    if (block.type === "tool_use" && (block.name === "Task" || block.name === "Agent")) {
      console.log(`Subagent invoked: ${block.input.subagent_type}`);
    }
  }
}
```